**A deleted permission policy that stays in force**

Removing `permission_policy` from a toolset's `default_config` in a Managed Agents agent file can yield a plan with no changes, leaving the previous value active. Later, an unrelated update to that agent may return the key to its default, and the plan will not list it. To avoid both surprises, state the complete value, for instance `default_config: {permission_policy: {type: auto}}`, defaults included, instead of dropping the key or using `{}`. Keys under `metadata` differ: deleting one removes it. This is how the Anthropic CLI's `ant apply` treats keys nested in fields.